When a veterinary-supplies retailer standardized on Claude Opus 5 in late July 2026, its developer left one exception in the config: an experimental job kept an older model, with the comment "preview feature, newest Opus not accepted yet, recheck later."

The job uses Dreams, a Claude Platform feature in research preview, and the comment is out of date. On August 1, 2026, Dreams added support for Claude Opus 5 (`claude-opus-5`), about a week after the model's launch on July 24, 2026. The developer can remove the exception and point the Dreams job at Claude Opus 5 like the rest of the system. The addition of the model did not change the feature's stage: Dreams was still a research preview on that date.